Six steps take a Zoom Virtual Agent integration from setup to teardown. A campaign or entry ID is first configured in Virtual Agent admin, and the SDK is then initialized in a web or WebView container. The integration waits for readiness, registers bridge handlers if native orchestration is needed, and handles conversation lifecycle and UI state. Finally it ends the chat and cleans up its listeners. The partner-built Zoom plugin for Claude, in Anthropic's anthropics/knowledge-work-plugins repository, records this sequence as the common lifecycle pattern in its `build-zoom-virtual-agent` skill.